**New to EFS on Bedrock. What happens when Claude traffic gets flagged, and who has to respond?**

Under Enterprise Frontier Safeguards (EFS) on Amazon Bedrock, possible misuse found by automated review becomes a Safety Case. It arrives as a Case file in the S3 bucket, under the `review-cases/` prefix, and lists the transcripts that were flagged.

The work belongs to whoever holds the bucket, which may be the platform or the end customer. That party should read the listed transcripts and investigate. Then it should write a response to `review-responses/CASE_ID.json`, replacing `CASE_ID` with the Case's ID. The deadline is 7 days from the Case's arrival, counted in calendar days.